An engineering manager has a new sensor design and asks the company's lawyer whether their AI tool can write the wording that defines what a patent would protect.

The IP Counsel Plugin (`ip-legal`) from Anthropic's claude-for-legal repository does not draft patent claims. Its README gives the reason: patent prosecution with claim strategy is a specialist craft that needs a patent agent or patent attorney, and it should not be outsourced to a generalist tool. The claims for the sensor therefore go to such a specialist.

The README limits the plugin's patent work to four things. One is freedom-to-operate (FTO) triage, which asks whether a product is blocked by someone else's patent. The others are IP clause review in agreements, portfolio renewal tracking and infringement triage. The lawyer could use FTO triage on the sensor product while the specialist writes the claims.